**Q: With that much animation in the Canopy demo spec, I assume accessibility got skipped entirely. True?**

It was not skipped. The Canopy build plan, which describes a JIRA-like app in Anthropic's archived `riv2025-long-horizon-coding-agent-demo` repository (`prompts/canopy/BUILD_PLAN.md`), has six accessibility requirements, and one addresses motion directly: the app must respect `prefers-reduced-motion`.

Color contrast must meet WCAG AA at minimum, which the plan states as 4.5:1 for text. Every interactive element needs a visible 2px focus ring, and the full app must be navigable by keyboard. For screen readers, all controls need ARIA labels. Font scaling has to work at up to 200% zoom.